**Q: Two Console Admin API keys, same organization. The newer one reads the Compliance API Activity Feed fine, the older one gets 403. What's different?**

The likely difference is when each key was created. A Claude Console Admin API key (`sk-ant-admin01-...`) created while the Compliance API was not enabled for the organization does not carry the `read:compliance_activities` scope. Such a key is still valid, so it authenticates, but `GET /v1/compliance/activities` rejects it with a 403 `permission_error`.

To confirm, read the error message: the list after `Got:` shows the scopes that the key holds, and `read:compliance_activities` will be absent for the older key. Use the key that was created while the Compliance API was enabled for your Activity Feed calls.